How many tools does one catalog search surface on Claude Platform? Five at most by default, unless Claude supplies a `limit` as part of its search input. The number refers to the tool search tool, which Claude 4.5 and later models use to discover tools that weren't loaded up front. The API executes the query and hands back the matches as `tool_reference` blocks.